A law firm's billing tool saves March's Claude spend per client matter on April 2 and treats the snapshot as closed. A week later, the developer reruns the query and gets different numbers, although the saved rows summed correctly and looked fresh.

The tool reads a report by project and project tag from the Usage and Cost Analytics API on Claude Platform, which is in beta (header `analytics-usage-cost-2026-08-24`). In these reports, a past month's rows can change, and that behavior is expected: there is no fixed date on which a month becomes final.

The two checks that the developer relied on don't prove completeness. Rows that add up, together with a `data_refreshed_at` timestamp later than the month's end, can still describe an incomplete month. The billing tool should treat its April 2 snapshot as provisional and request March again later.